"Batch request" and "Message Batch" mean different things in the rate limits of Claude's Message Batches API. A Message Batch is the whole, and a batch request is one part of it. A single Message Batch can hold thousands of batch requests, each counting toward the limit on the processing queue. A batch request remains in that queue until the model has successfully processed it.